Code that reads only the first tool request in a Claude API response misses any others that arrived with it. A hand-written Python agent avoids this by looping over every block in `response.content`, producing a `tool_result` for each `tool_use` block, and collecting them in one list. However many results there are, the conversation grows by exactly two messages, assistant first:

```python
messages.append({"role": "assistant", "content": response.content})
messages.append({"role": "user", "content": tool_results})
```

The list `tool_results` holds one entry per request, each with its own `tool_use_id`. This collect-then-send pattern is how the loop handles parallel tool calls.